**Tabletop drill: an upgrade of self-hosted Claude Managed Agents goes wrong**

Read each prompt to the on-call operator, wait for an answer, and compare it with the expected response.

**Prompt 1: "The upgrade stopped partway. Do you go back?"**
Expected: not yet. A failed upgrade gets troubleshooting first, since it may still be possible to finish it. Rollback, the return to the release that ran before, is for an upgrade that causes a problem you can't fix.

**Prompt 2: "The upgrade finished, and it caused a fault that nobody can fix. What do you save?"**
Expected: the new release's configuration, because running the upgrade again overwrites it. On Kubernetes that means the values files. On Docker Compose it means `.env` and `compose.config.yaml` from the new Compose directory, which might be the only place where a secret is stored.

**Prompt 3: "Which files start the old server?"**
Expected: the ones from before the upgrade, because a setting from a later release keeps the old server from starting. Kubernetes operators place the old server values file and each old sandbox values file in the top directory of the old release's archive. Docker Compose operators edit the two files in the old Compose directory.

**Prompt 4: "Can those files run unchanged?"**
Expected: no. They can hand back access that was withdrawn later. The operator repeats four kinds of change: sign-in issuers, removed access such as a group's role or an allowed host, replaced credentials, and the egress gateway. For issuers, the current `auth.issuers` value replaces the old one, or one person might be able to pass as another.

**Prompt 5: "The deployment uses workload authorization grants."**
Expected: stop and read the rollback rules for grants, because a rollback can lose their credentials or restore removed access.